A site reliability engineer keeps his dashboards and alerts in Grafana. His manager has suggested trying the Engineering plugin from Anthropic's knowledge-work-plugins repository, and before installing it he checks whether it assumes a different product for watching system health.

The relevant category is Monitoring, which the Engineering plugin's files call `~~monitoring`. That placeholder stands for whatever monitoring tool the user connects. The plugin includes an MCP server for Datadog, and it lists New Relic, Grafana and Splunk as other options.

Grafana is one of the named alternatives, so he would connect a Grafana MCP server rather than use the included Datadog one. The plugin is tool-agnostic, describing its workflows by category, and any MCP server in the Monitoring category works. He installs it with:

```bash
claude plugin marketplace add anthropics/knowledge-work-plugins
claude plugin install engineering@knowledge-work-plugins
```